A stale catalog can hide a plugin from Claude Code. When the marketplace (the plugin catalog) isn't refreshed before an install, as happens offline, the lookup runs against your older local copy. Run `/plugin marketplace update <marketplace>` in a session and repeat the install. Suspect the plugin name if the second attempt fails the same way. You can recognize this case because the error `Plugin "<name>" not found in marketplace "<marketplace>"` comes with one of two hints, `The marketplace couldn't be refreshed (...)` or `Your local copy may be out of date — try claude plugin marketplace update <marketplace>`.